# Design Note: Supporting AWS and Google Cloud in One Rate Limit Script

**Goal.** One internal script should list a workspace's rate limits on either cloud platform. The Claude API's List Workspace Rate Limits endpoint, `GET /v1/organizations/workspaces/{workspace_id}/rate_limits`, is callable on Claude Platform on AWS and on Google Cloud (Anthropic managed). The base URL and the authentication differ between the two, so the script keeps one branch per platform.

**AWS branch.** Besides signing the request with AWS SigV4 (AWS's request-signing scheme) using an access key ID and secret access key, this branch sends two headers that the Google Cloud branch has no counterpart for:

```bash
-H "x-amz-security-token: $AWS_SESSION_TOKEN" \
-H "anthropic-workspace-id: $ANTHROPIC_AWS_WORKSPACE_ID"
```

The first carries the AWS session token, which makes three AWS credential values in total. The second is sent on top of the `$WORKSPACE_ID` already in the URL path, so the configuration holds `ANTHROPIC_AWS_WORKSPACE_ID` and `WORKSPACE_ID` as separate settings.

**Google Cloud branch.** Authentication here is a single header. Its bearer value is a Google Cloud access token printed by the `gcloud` command-line tool, used in place of an Anthropic API key. The whole call is:

```bash
curl https://claude.googleapis.com/v1/projects/$ANTHROPIC_GOOGLE_CLOUD_PROJECT/locations/global/claudeOrganization/invoke/v1/organizations/workspaces/$WORKSPACE_ID/rate_limits \
    -H 'anthropic-version: 2026-10-21' \
    -H "Authorization: Bearer $(gcloud auth application-default print-access-token)"
```

**Configuration by branch.**

| Setting | AWS | Google Cloud |
|---|---|---|
| Workspace in the path | `WORKSPACE_ID` | `WORKSPACE_ID` |
| Credentials | access key ID, secret access key, session token | token from `gcloud` |
| Extra workspace header | `anthropic-workspace-id` | none sent |
| Platform value in the URL | `AWS_REGION` | `ANTHROPIC_GOOGLE_CLOUD_PROJECT` |